**Before approving a domain verification: a checklist for Compliance API administrators**

A request arrives to verify `partner.example.com` so that the Compliance API Activity Feed covers contractors who use it. Work through these checks first.

1. **Confirm what verification buys.** Account-level activities belong to a member's account, not to one organization, so `organization_id` is `null` on them. Account deletion and trusted-device enrollment are examples. The feed records them only for members whose email domain the parent organization has verified.

2. **Check the exact hostname.** A verified `example.com` does nothing for `partner.example.com`, because every subdomain counts separately. A domain you cannot verify, such as `gmail.com`, can't be brought in at all.

3. **Check whether the parent organization requires SSO.** If it does, the new domain inherits the requirement for the same products. It reaches everyone with an address on that domain, including non-members, and anyone absent from your identity provider is then unable to sign in.

4. **Set expectations about the past.** Recording begins at verification, and earlier activity is not backfilled.

5. **Look at entries already present.** Until about 17:00 UTC on November 13, 2026, the feed could also record these activities for members on unverified domains, and those entries remain. Entries recorded for a member on a domain you haven't verified come back with placeholders: `0.0.0.0` in `ip_address`, `UNKNOWN` in `user_agent`, and `null` for each `previous_value` and `current_value` of `claude_user_settings_updated`. Verification restores most of these details.

6. **Carry it out.** Use the **Verify your domain(s)** step in [Set up single sign-on (SSO)](https://support.claude.com/en/articles/13132885-set-up-single-sign-on-sso).